The `new` subcommand of the `matter-workspace` skill, in Anthropic's litigation-legal plugin, creates a matter workspace, which is a folder holding one client or engagement's context:

```
/litigation-legal:matter-workspace new <slug>
```

Under the skill's instructions, Claude runs a short intake interview and then writes `matters/<slug>/matter.md` inside `~/.claude/plugins/config/claude-for-legal/litigation-legal/`. It also seeds two companion files, `history.md` and `notes.md`. The slug is the matter's short name.